The Anthropic SDK retries a failed request 2 times by default. Anthropic's example Python async tool loop for the Claude Messages API configures its client to retry up to 10 times instead. The loop manages tool calls that were answered with `status: "running"` and whose results come later, and the higher retry count keeps a short API overload from ending the loop while such a call is running.